**We split traffic between Amazon Bedrock and Google Cloud. Can both carry Claude's thinking across a compaction, or is one of them behind?**

Both offer it, and at the same stage. Compaction with preserved thinking, which lets thinking blocks in turns kept after a compaction block stay valid, is in beta on Amazon Bedrock and on Claude Models on Google Cloud (Google managed). It's also in beta on the Claude API, Claude Platform on AWS and Microsoft Foundry. The beta header is `compact-2026-09-04`.

The supported models are:

- Fable: `claude-fable-5-1`, `claude-fable-5-2`
- Mythos: `claude-mythos-5-1`, `claude-mythos-5-2`
- Opus: `claude-opus-5-5`, `claude-opus-5-6`
- Sonnet: `claude-sonnet-5-5`, `claude-sonnet-5-6`
- Haiku: `claude-haiku-5-5`